List Events and Stream Events are the two operations for reading a session's events in the beta Bedrock API of the Claude Platform. Both use `GET`. List Events is served at the session's `/events` path, and Stream Events adds `/stream` after `/events`. The placeholder `{session_id}` is the identifier of the session being read.

```
GET /anthropic/v1/sessions/{session_id}/events
GET /anthropic/v1/sessions/{session_id}/events/stream
```